**Spending a whole afternoon on code review**

Samir has twenty pull requests to get through and is prefixing every message with a request to use his review helper. He would prefer the conversation itself to behave as the reviewer from the start.

Claude Code's `--agent <name>` flag fits. A subagent is a specialized assistant with its own system prompt and tool access, and it normally handles delegated side tasks. With this flag, the session's main thread takes on that subagent's tool restrictions and model:

```bash
claude --agent code-reviewer
```

To confirm that it is active, Samir checks the startup header, where the agent name appears as `@<name>`, in his case `@code-reviewer`.

The flag accepts built-in subagents as well. When he wants a session for searching an unfamiliar codebase, he can pass `Explore`, the built-in agent for searching and analyzing code:

```bash
claude --agent Explore
```